**Question:** There are three Anthropic keys in our secrets manager, starting with `sk-ant-api01-`, `sk-ant-api03-` and `sk-ant-admin01-`. Which ones can I point at the Compliance API?

**Answer:** Two of the three work with `/v1/compliance/*`.

- `sk-ant-api01-...` is a Compliance Access Key, and the Compliance API accepts it.
- `sk-ant-admin01-...` is an Admin API key, which the Compliance API also accepts.
- `sk-ant-api03-...` is a regular Claude API key. It authenticates calls to Claude models on the Claude API and can't authenticate Compliance API calls.

The two valid types differ in reach: the Compliance Access Key is for full access, while a Console Admin API key is for Activity Feed access. On Claude Platform on AWS and Claude Models on Google Cloud (Anthropic managed), use the platform's credentials instead of a key.